The `CRAWL.md` instructions in the fraud-detection skill of Anthropic's healthcare plugin give Claude a web-search template for discovering a state's Medicaid policy index URL:

```
<state name> Medicaid provider manual policy guidelines billing site:.gov
```

The page being sought is the provider-manual or policy-guidelines index published by the state Medicaid agency. A summary page from CMS.gov or KFF is explicitly not the target of this search.